**Since `anthropic.MessageNewParams` is strictly typed, I'd have to hand-build the whole JSON request to add one extra property, wouldn't I?**

You can keep the typed params. The Anthropic Go SDK has a request option, `option.WithJSONSet`, that adds a field the struct doesn't include to the request body. It takes two arguments: a path written in sjson syntax that says where the field goes, and the value to put at that path.

```go
message, err := client.Messages.New(
	context.TODO(),
	anthropic.MessageNewParams{
		MaxTokens: 1024,
		Messages: []anthropic.MessageParam{
			anthropic.NewUserMessage(anthropic.NewTextBlock("Hello, Claude")),
		},
		Model: anthropic.ModelClaudeOpus5_6,
	},
	option.WithJSONSet("some.json.path", map[string]string{"my": "object"}),
)
```

Here `some.json.path` and the map are placeholders; substitute the path and value you need to send.